**Strict tool use plus detailed descriptions**

Strict tool use, enabled with `"strict": true` in a Claude API tool definition, makes each completed call match the tool's `input_schema`. It is one of two measures against invalid tool calls. The other is writing more detailed `description` values during development, since an invalid call usually means Claude didn't have enough information to use the tool.

```json
{
  "name": "get_stock_price",
  "description": "Retrieves the current stock price for a given ticker symbol. The tool will return the latest trade price in USD.",
  "strict": true,
  "input_schema": {
    "type": "object",
    "properties": { "ticker": { "type": "string" } },
    "required": ["ticker"]
  }
}
```